A computer science senior, weeks from graduating, wonders whether having learned to program alongside AI will count for or against her when she applies for her first job.

Boris Cherny asked DoorDash co-founder and CTO Andy Fang for advice to new grads at the close of their Office Hours interview. Fang noted that new grads are picking this up quickly in a lot of ways, and his encouragement was to "stay curious, play around with the tools." He explained why it matters to employers: what excites companies like DoorDash about new-grad talent, he said, is people who have grown up with this paradigm of working and who can surprise the company with ways to leverage technology that it didn't think were previously possible. On Fang's account, the senior's familiarity with AI is what DoorDash is looking for, and continuing to experiment is how she builds on it.